**The gateway nickname that keeps limits low**

Priyanka's company routes Claude Opus 5.5 through a gateway under an in-house alias. Staff on Claude Desktop on third-party (3P) still can't save skills above 400 KB, and setting `anthropicFamilyTier` changed nothing.

With skill scanning on, the 1 MB limit needs a model ID that providers use, such as `claude-opus-5-5` or `us.anthropic.claude-sonnet-5-5`. A gateway alias or an Amazon Bedrock application inference profile ARN isn't one. `anthropicFamilyTier` has no effect on size limits.

The setting she needs is `behavesAs`, placed on the `inferenceModels` entry for the alias. Its value must match the model behind the ID: `claude-opus-5-6`, `claude-opus-5-5`, `claude-sonnet-5-6`, or `claude-sonnet-5-5`. Priyanka uses `claude-opus-5-5`. She should know beforehand that `behavesAs` also changes how sessions on that ID behave, so its effect reaches beyond scans.